An idle Claude Managed Agents session may simply be waiting for the application to answer a paused tool call. A PHP loop that reads the stream from `$client->beta->sessions->events->streamStream()` stays connected in that case, replying to every paused call where the call's own event appears. For any other stop reason on an idle event, it leaves the loop and releases the stream with `$stream->close()`. The waiting case is identified by the stop reason type `requires_action` on the `session.status_idle` event.

```php
if ($event->type === 'session.status_idle' && $event->stopReason->type !== 'requires_action') {
    break;
}
```